**Some of my usage rows have `model: null`. I never saw that in the old usage report. What are they?**

Code execution is reported that way. The legacy Usage and Cost API left code execution out of its usage report, while the Usage and Cost Analytics API (beta) includes it as usage rows whose `model` is `null`. Any code that groups by model should be ready for that value.

Two metrics are new as well. The legacy API had no request counts, whereas the Analytics API returns `requests` on both the usage and cost endpoints. Usage rows additionally carry `total_tokens`. One exception applies on the cost endpoint: `requests` is `null` in every row when you group by `cost_type` or `token_type`.